To swap a long tool-calling conversation for a summary at a moment you choose, use developer-triggered compaction, a beta feature. At the API level, sending the `compaction` param gets back one `compaction` block that takes the place of the summarized messages. If the conversation is driven by the Anthropic Python SDK tool runner (`client.beta.messages.tool_runner()`), one method does the work for you: `runner.compact_before_next_turn()`. Enabling the feature remains your job, because the runner won't attach the beta itself. Pass `betas=["compact-2026-09-04"]` when you build the runner.